**I remember the clinical-trial-protocol skill giving secondary endpoints more room than the primary one in the efficacy write-up. Have I got that right?**

You have. The clinical-trial-protocol skill in Anthropic's anthropics/healthcare repository sets length targets in lines. Section 8 of the protocol, Study Assessments and Procedures, has a target of 800 lines. Within it, Section 8.1 (Efficacy Assessments) gets 100 lines, split into 40 lines for primary endpoint measurement and 60 lines for secondary endpoint measurements. Keep in mind that the 40 lines describe the primary endpoint alone, while the 60 lines cover all of the secondary endpoints, of which the skill expects 2-5.